**Reinstalling usually doesn't reset the date**

An IT admin hears that a partner company's staff can have Claude send Outlook mail without confirming each time. His own users can't, so he plans to remove the integration and add it back.

That usually won't work. On Team and Enterprise plans, Claude's Microsoft 365 connector limits the Always allow setting (use a tool without asking) for 11 email-sending, calendar, automatic-reply and Teams messaging tools. Organizations that added the connector for the first time after November 9, 2026 are exempt, unless they've enabled HIPAA. Their admins can set each tool to Always allow, Always ask (previously Needs approval) or Blocked, as for any other write tool.

Removing and re-adding the connector usually keeps the organization's original install date, so it usually doesn't change whether the limit applies to his organization.